**Managing which sites the Claude Desktop built-in browser can use**

Administrators got control over Claude Desktop's built-in browser on 2026-09-17, in v2.2553.0. Whether the browser is allowed is a boolean, `builtinBrowser.enabled` in JSON and `builtinBrowserEnabled` as an MDM (device management) key. The default policy for sites, either `allow` or `block`, is `builtinBrowser.defaultDomainPolicy`, or `builtinBrowserDefaultDomainPolicy`. Permitted sites are listed as strings in `builtinBrowser.allowedDomains` (`builtinBrowserAllowedDomains`), and barred sites in `builtinBrowser.blockedDomains` (`builtinBrowserBlockedDomains`). This example allows the browser with a default policy of `block` and an allowed list:

```json
{
  "builtinBrowser": {
    "enabled": true,
    "defaultDomainPolicy": "block",
    "allowedDomains": ["<string>"]
  }
}
```